**Honest skeptic here: regular tool use already works. What does exposing my tools as Python functions buy me?**

It puts Claude's coding strength to use. Claude is trained on large amounts of code, so programmatic tool calling on supported models, such as Claude Opus 5.6 and Claude Sonnet 5.6, presents your tools as callable Python functions. Composition then becomes plain control flow. A loop over 20 employee records, an `if` that acts only on those over budget, or one call feeding another is written as Python instead of costing a model round trip at each step. The feature needs the code execution tool at `code_execution_20260120` or later. It is a weak fit when each call depends on Claude reasoning over the previous result, because the script can't skip that round trip.